The Binder Gauntlet guide, in Anthropic's `anthropics/life-sciences` repository, limits what can be claimed for de novo miniprotein designs at the end of a run. Designs that survive the guide's manual review, its hand checks, are candidates for expression and a binding assay. A qualified protein scientist decides which of them go to the bench. In the guide's words, "The assay is the first point at which anyone can say that a design binds."